**Global instructions and projects in Claude Cowork**

Global instructions and projects are the two kinds of standing context that a user sets up deliberately in Claude Cowork, and they are the context that reliably carries from one task to the next. Global instructions are a written brief that applies to every Cowork session. A project is a workspace for one stream of work, where Claude builds memory automatically from the conversations held inside it. Most people begin with global instructions and then add projects once they notice work that keeps recurring.